**Q: I'm new to server-side fallback on the Claude API. If I write `speed: "fast"` on a fallback entry, will it just slow down gracefully when fast mode isn't possible?**

It won't. On a fallback entry, `"fast"` means fast only, with no step down to standard speed. There are two ways it fails:

- If the entry's model has no fast mode, the whole request returns a 400 error.
- If your fast mode limit on that model is 0, or you have reached it, you receive the previous refusal instead of an answer from that model.

The graceful behavior you describe comes from leaving `speed` off the entry. On a request that sets `speed: "fast"`, such an entry runs fast where fast mode is available and has room, and at standard speed otherwise.